**Q: Cheat sheet, please: which Go methods take a Managed Agents vault from creation to retirement?**

Four methods cover it. A vault in Claude Managed Agents (beta) stores the credentials for MCP servers, and sessions attach it by ID. In the Go SDK:

1. `client.Beta.Vaults.New` creates the vault.
2. `client.Beta.Vaults.Credentials.New` adds a credential to it.
3. `client.Beta.Vaults.Credentials.Update` rotates a credential, for example after a token refresh.
4. `client.Beta.Vaults.Archive` archives the vault.

The archive call takes the vault ID and an empty params struct:

```go
_, err = client.Beta.Vaults.Archive(ctx, vault.ID, anthropic.BetaVaultArchiveParams{})
if err != nil {
    panic(err)
}
```

Steps 1 and 4 act on the vault itself, while steps 2 and 3 use the nested `Credentials` namespace.